When a bad build of an insurer's claims-summary plugin reaches adjusters, the on-call engineer digs out last week's zip file and uploads it again. The history is filling up with duplicates of old builds.

Claude Enterprise's Plugins API can switch builds without another upload. `POST /v1/organizations/plugins/{plugin_id}` sets the served version, meaning the version that members of the organization receive. Passing an earlier version rolls back, and passing a newer one promotes a build that was stored without being served. No new version is created, adjusters have the change before the response returns, and the response is the plugin object.

The request needs an Enterprise Admin API key with the `write:plugins` scope. It applies to organization-owned plugins, and a member-owned plugin returns `403`. Each successful call also pins the plugin to that version, and a pinned plugin cannot be unpinned.